**Knowing when your own team has taken over case review**

A developer at a freight-booking company has just pointed a Claude workspace at the company's own Google Cloud Storage bucket. She wants to launch her dispatch assistant, but first she needs proof that Anthropic's reviewers are switched off for that workspace.

Her setup uses customer-owned storage in Enterprise Frontier Safeguards (EFS), a beta offering on Claude Platform that keeps a workspace's Sealed Safety Data in the customer's bucket. With EFS, reviewing Safety Cases is her own team's job, and turning off Anthropic Human Review can take up to 2 hours.

To check, she opens the Workspaces page in the Claude Console (https://platform.claude.com/settings/workspaces), opens the workspace's side panel, and reads **Case review by**. A value of **My organization** means that Anthropic Human Review is off. If the field shows anything else, she contacts her Anthropic account team before sending real traffic.